Mei published a new budgeting skill an hour ago, but finance staff opening the skill list in Excel keep getting yesterday's set. Her company runs the Claude for Microsoft 365 add-in through Vertex AI, and a caching proxy sits in front of the bootstrap endpoint that returns the `skills` array of admin-provisioned skills. The endpoint sends `Last-Modified` and no caching header, which she assumed was safe.

It isn't: a response with `Last-Modified` and no `Cache-Control` can be stored by a cache too. The fix is to serve the bootstrap response with this header:

```http
Cache-Control: no-store
```

With `no-store`, no cache between the add-in and the endpoint answers with an older copy, so the add-in's bootstrap calls receive the endpoint's current response.